**What is counted in the latency shown after an Inference hooks test?**

Opening the connection is counted, along with the exchange itself. When a Claude Enterprise Owner tests an AI security server endpoint, the synthetic prompt travels over a new connection, and Anthropic times that lone request with the handshake included. The value that appears is the round-trip time reported by **Test connection** in the Inference hooks endpoint dialog box.